Someone who wants to compare prices or look for a gift across Amazon, Walmart, Target, Best Buy and other major US retailers can do it from one place with Claude's help. Claude handles the shopping across the stores, while the payment step happens on Supraise. The Claude marketplace plugin that provides this is called Shopping by Supraise.